**Archiving Claude projects: purpose**

Archiving is a way to organize projects in Claude and declutter the project list. It is particularly useful for two kinds of project: those that are completed, and those a user isn't actively working on but may need to reference in the future. Conversations in an archived project stay accessible, and the project can be unarchived later.